Wen is building an internal admin form for a travel agency. Staff will paste in an identifier and press a button to remove a callback registration from the agency's Claude organization. He needs to know what the form must collect and how to validate it.

The Claude API's Delete Organization Webhook Endpoint method takes a single path parameter, `webhook_endpoint_id`. It is a string holding the ID of the webhook endpoint to delete, and its maximum length is 2048. The value goes into the URL itself:

```
DELETE /v1/organizations/webhooks/{webhook_endpoint_id}
```

One text input that rejects anything longer than 2048 is therefore enough for the form. The backend adds the required header `anthropic-beta: webhooks-2026-10-07`. This beta feature returns `404` until Anthropic turns it on for the organization, and it is unavailable to organizations with HIPAA readiness enabled.